The mcp-builder skill's evaluation guide, in Anthropic's anthropics/skills repository, says the answers in an MCP server evaluation must be diverse. Each one stays a single verifiable value, while the set as a whole covers varied modalities and formats. The guide illustrates this with three concepts. A user can be answered as a user ID, user name, display name, first name, last name, email address or phone number. A channel can be given by channel ID, channel name or channel topic. A message can yield a message ID, message string, timestamp, month, day or year.